**`OTEL_RESOURCE_INCLUDE_HOST` for checking console hooks**

`OTEL_RESOURCE_INCLUDE_HOST` set to `"1"` makes Claude Code include the computer's name in the telemetry it sends to an organization's own OpenTelemetry collector. Claude Code doesn't send that name to Anthropic. An admin adds the `env` entry beside `hooks` in the JSON on the Enterprise Admin Console's **Claude Code** page, after filling in **OTLP endpoint** on the **Telemetry & updates** page. The collector then shows every computer that sends telemetry, whereas `/status` in Claude Code covers a single computer.

```json
{
  "env": {
    "OTEL_RESOURCE_INCLUDE_HOST": "1"
  }
}
```